# Annotated Settings File: Claude Fable 5.1 Constants for a Python Project

The module below is application code that records facts about the model in one place. Its variable names are the project's own.

```python
FABLE_5_1_IDS = {
    "claude_api": "claude-fable-5-1",
    "claude_platform_on_aws": "claude-fable-5-1",
    "microsoft_foundry": "claude-fable-5-1",
    "google_cloud_google_managed": "claude-fable-5-1",
    "google_cloud_anthropic_managed": "claude-fable-5-1",
    "bedrock": "anthropic.claude-fable-5-1",
    "bedrock_runtime": "global.anthropic.claude-fable-5-1",
}
MAX_OUTPUT = "128K tokens"
DEFAULT_EFFORT = "high"
USD_PER_MTOK = {
    "input": 10.00,
    "cache_write_5m": 12.50,
    "cache_write_1h": 20.00,
    "cache_read": 0.25,
}
```

**`FABLE_5_1_IDS`.** Five of the seven platforms share the plain ID. Amazon Bedrock adds the `anthropic.` prefix, and Amazon Bedrock (bedrock-runtime) adds `global.anthropic.`. Claude Platform on AWS takes no prefix despite running on AWS.

**`MAX_OUTPUT`.** This is the synchronous Messages API limit. No 300k entry appears, because Claude Fable 5.1 is missing from the models that support up to 300k output tokens on the Message Batches API with the `output-300k-2026-03-24` beta header. Those models are Claude Haiku 5.5, Sonnet 4.6, Sonnet 5, Sonnet 5.5, Opus 4.6, Opus 4.7, Opus 4.8, Opus 5 and Opus 5.5. Claude Fable 5.2, Opus 5.6 and Sonnet 5.6 are also absent.

**`DEFAULT_EFFORT`.** The value shows what the Claude API applies when a request omits the `effort` parameter. It also holds for Claude Fable 5.2, but Claude Opus 5.6, Sonnet 5.6 and Haiku 5.5 default to `medium`. Models that have no listed default do not support `effort`.

**`USD_PER_MTOK`.** Amounts are dollars per million tokens. Both kinds of prompt cache write cost more than ordinary input, at 1.25 times base for the 5-minute write and 2 times base for the 1-hour write, while a read costs one fortieth of base.